**Briefing: the Salesforce plugin in the Claude marketplace**

The Claude marketplace on claude.com carries a plugin titled "Salesforce - Beta", found at https://claude.com/marketplace/plugins/salesforce-headless-360. It is built on the Salesforce MCP Server (MCP stands for Model Context Protocol), which the listing also calls by its longer name, the Salesforce Headless 360 MCP Server.

*What it claims to do.* According to the listing, the server lets teams securely access Customer 360 data and Salesforce capabilities "without leaving the chat". The listing attaches a condition to that access: it happens "while honoring Salesforce security, permissions, and governance."

*What knowledge workers get.* The listing describes five kinds of activity for knowledge workers, and says that all of them are grounded in real Salesforce data:

- asking about pipeline
- summarizing cases
- creating campaigns
- drafting updates
- reasoning across accounts, opportunities and more

*Release status.* The Beta label in the plugin's title is repeated in the body of the listing, which states that the Salesforce Headless 360 MCP Server "is a Beta Service". Readers who want to learn more are sent to the developer documentation at https://developer.salesforce.com/docs/platform/hosted-mcp-servers/guide/headless-360-mcp.html.